Restating the same project background, team preferences and standards in every interaction spends tokens on redundant explanation. For agents built with the Claude Agent SDK, the Claude Cookbook's Python chief of staff tutorial, published September 12, 2025, recommends writing that material down once, which cuts token usage and keeps the agent's behavior consistent. The place to write it is the project's persistent memory file, CLAUDE.md.